**Where configuration comes from in a desktop app worktree session**

Settings, hooks, skills, agents, commands and MCP servers defined in `.mcp.json` come from the main checkout's root when a Claude Code session in a git worktree (an isolated second checkout) is started from the desktop app. Hook commands execute in that root folder too. The exception covers some sessions, an SSH session on a repository subfolder being one example, which take their project configuration from the worktree and run hooks there. In both cases one variable tracks the folder in use: `${CLAUDE_PROJECT_DIR}` names the main root normally and the worktree in the exceptional sessions.